**Resume imported session?** is the prompt that Claude Desktop, connected to Claude for Government, shows the first time you send a message in an imported conversation. It appears whether the conversation came from the Claude for Government Web import (the import from the web app) or from a zip file exported on another computer. Click **Trust and resume** to continue the conversation. Claude Desktop asks only on the first message in each imported conversation.